VPC Service Controls, when it protects a Google Cloud project, stops data sharing by default. This matters on Claude Models on Google Cloud (Google managed) because data sharing is how a project meets the 30-day retention requirement for Claude Opus 5.6, unless the project is approved for zero data retention with that model. The setting gives Anthropic access to your prompts to Claude Opus 5.6 and its responses. To have it allowed in a protected project, file a support case with Google Cloud.